**Case notes: engineering results attributed to Fable at Ramp and Anthropic**

The results below are the speakers' own reports about the model Fable, given in the Ramp episode of Office Hours with Boris Cherny.

*Case 1: import cycles.* Ramp CTO Rahul Sengottuvelu said he threw the deep, critical problems of Ramp's codebase at Fable. That codebase is a large Python monolith, and his first instruction was to fix every import cycle in it.

*Case 2: a lazy app.* Ramp's app involves an enormous number of Python modules when it boots, so he also asked Fable to make it lazy. His verdict covered both tasks: Fable made a lot of progress, and a lot of the code was merged.

*Case 3: CI duration.* Boris Cherny, creator of Claude Code at Anthropic, recounted a job done with a dynamic workflow, meaning Claude orchestrating a group of subagents. Fable kept profiling his team's CI and landing optimizations. After code went in, it scheduled itself through a routine to run again one day later and collect real production data, a cycle that continued for days. Cherny recalled the outcome as a drop "from, I think, 18 minute P50 to 6 minute P50," where P50 is the median. Fable presented a chart when it had finished. Austin Ray, a Staff Software Engineer at Ramp, remarked that Sengottuvelu is a huge advocate of minimizing CI time.

*Ramp's stated outlook.* Sengottuvelu said the company has tried to aim its building at what arrives three to six months out. His reasoning is that something built for what is available today might already be too late when it ships.